Priya, a contractor, has inherited an iPhone app whose customer support chat has stopped working. She wants a short sanity check before she spends an afternoon in the debugger.

The partner-built Zoom plugin in Anthropic's GitHub repository anthropics/knowledge-work-plugins has one: the "Contact Center iOS 5-Minute Preflight Runbook". It is a checklist for Zoom Contact Center iOS integrations, and its opening instruction is "Use this before deep debugging." Inside the plugin directory, `partner-built/zoom-plugin`, the file is at:

```
skills/contact-center/ios/RUNBOOK.md
```

Priya should know what status the file has. The runbook calls itself an operational convention that is recommended, and it is not a required skill file. The entrypoint of the skill is `SKILL.md`. She can work through the runbook's checks on credentials, lifecycle order and event handling first, then debug in depth if the fault remains.